Some parts of a Zoom Phone project are handled by other skills in the Zoom plugin from Anthropic's knowledge-work-plugins repository. OAuth setup and token lifecycle belong to the oauth skill, REST access to Phone and account resources to rest-api, and event delivery with signature validation to webhooks. A blended journey that mixes Zoom Phone with Contact Center brings in the contact-center skill. The skill that chains out to these four is `build-zoom-phone-integration`.